**I'm a product manager and I hate pulling engineers off their work for every little prototype. Would something like Lazy AI help a non-engineering team?**

That is a use Anthropic's case study on Lazy AI describes. According to the case study, Lazy AI, a Claude-powered platform for building web apps from conversational prompts, lets business teams modify and tailor systems to their needs without relying heavily on engineering resources. Lazy AI's Co-Founder & CEO, Peter Szalontay, spoke from the same role: "As a product manager, I didn't have time to relearn how to code. Now I'm able to independently prototype my software projects without bugging our engineers."